An online furniture retailer lets an agent rewrite its product catalogue in large batches. The admin panel labels every batch "Job 1", "Job 2" from a home-made counter, and merchandisers cannot tell which is which.

With dynamic workflows in Claude Managed Agents (beta), each batch the agent launches is a workflow run, and the `workflow_run.created` event supplies what a label needs. It carries `workflow_run_id`, an identifier that starts with `wrun_`; `name`, which the model wrote or the server assigned; `description`; and `phases`, the stages the workflow declares.

The panel can key each row on `workflow_run_id` and show `name` as the title. It has to handle a `description` of `null`, which is what arrives when the workflow gives none. A status event follows `workflow_run.created`, so the row's state comes from that later event.